**Which tools does the FINNY connector expose to Claude? Exact names, please.**

The FINNY connector listed in the Claude marketplace provides seven tools:

```
get_campaign_performance
get_help_article
get_upload_status
list_campaigns
preview_prospect_upload
search_help_center
upload_prospects
```

Going by their names, two concern campaigns, three concern prospect uploads and two concern the FINNY help center. Those areas match what the connector lets FINNY users do: see campaigns and review their results, preview and upload prospects and follow recent uploads, and search the help center and read full articles. Users work with their FINNY account by asking Claude in plain language.